**Checking on work that runs in the background**

Camille, a data engineer, left a Claude Code migration job running as a background session yesterday and updated Claude Code this morning. Her terminal shows working, waiting, or done for her other sessions, but nothing for this one, even after she attaches.

A background session's status is visible in two places: its row in agent view, or the terminal once she attaches to the session. The terminal route uses the OSC 7501 Program Status Protocol, which the terminal must implement, and status reporting while attached requires Claude Code v2.1.326 or later.

A session can still be running an earlier version after an update. In that case she restarts it from her shell, substituting the session's ID:

```bash
claude respawn <id>
```

If she only needs a quick look, the session's row in agent view gives her the status without attaching.